A garden shop employee spots a watering can filed among indoor décor and asks for it to be moved to garden tools, unsure of the shop's exact name for that group. The catalog-listings skill of the merchant agent, in Anthropic's anthropics/commerce-agents repository, treats a categorization fix as a listing update like any other, staged (proposed for approval) in the same turn.

For the destination, Claude is to use a category that a catalog read returned. Failing that, it uses the name the request implies and writes that name into the note as the assumption. The preview then shows the category before and after, and that is where the operator corrects the name. If the shop's label differs from what she typed, she fixes it there, and the live listing changes only after she approves.